More than 50 Azure services, written "50+" in the marketplace listing, fall within the reach claimed for one Claude plugin. Across those services, the listing says, Claude can optimize costs, diagnose infrastructure issues, validate deployments and list resources, all of which it describes as real-world tasks. A user who wants Claude to check a deployment or investigate an infrastructure problem on Azure would find these capabilities described under the Azure plugin on claude.com.